"What does this role actually let someone do?" Mei-Ling, who manages a data team, puts the question to her developer after seeing a role's name in their Claude API organization. The name alone does not settle it for her, and she wants the specific list.

Her developer turns to List RBAC Role Permissions, an operation among the Claude API's organization endpoints. It lists the permissions that an RBAC Role grants. The request is a `GET` on the role's own path with `/permissions` added:

```
GET /v1/organizations/rbac_roles/{rbac_role_id}/permissions
```

To use it, the developer substitutes the role's ID for `{rbac_role_id}`. The final segment matters: the same path without `/permissions` is a different operation, Get RBAC Role, which retrieves the role itself by ID. Since Mei-Ling asked about what the role grants, the version ending in `/permissions` is the one that answers her.